**Decision guide: which Claude API skill subcommand to use for preserved thinking**

Preserved thinking is the Claude API behavior, on models such as Claude Mythos 5.2 and Sonnet 5.5 and later, under which editing an earlier part of a conversation invalidates the `thinking` blocks after the edit. Four subcommands of the Claude API skill touch this topic.

**To understand the rule, use `migrate`.** It explains the check and lists the append-only form of each kind of edit.

**To repair an existing harness, use `/claude-api preserved-thinking-migration`.** This is the executable form of that explanation: scan, measure, fix, re-measure. It opens by fixing the scope, quality bar and baseline. It identifies the edits your harness makes, confirms them from the API's response, and corrects them singly, proving each fix the same way. You end with a break profile and a set of changes. Results are read per conversation (did it break, and at what turn), since a per-request tally counts one stale block many times.

**To work on spending, use `cost-optimize`.** It is a sibling workflow, and you do not need to run it first. The two overlap because most edits that invalidate thinking also restart the prompt cache. A prefix edit that `cost-optimize` uncovers while auditing for mid-task cache-breakers is the same finding as a preserved-thinking break, and a fix on the thinking side usually appears in cache-hit numbers too. A harness that already stays append-only for caching takes on no added cost.

**To iterate once the project has an eval, use `hillclimb`.** Set the drop count as the metric, apply one change per round, measure it, and then keep the change or revert it.